**Q: We're a brand-new project, nothing to migrate. I skipped the Claude Opus 5.6 migration guide for that reason. Did I miss anything?**

One part of it applies to you. The migration guide for Claude Opus 5.6 (`claude-opus-5-6`) has a heading called "Request requirements", and that is where the settings that can make the model return a 400 error are covered. Forced tool use, prefill and sampling parameters are among them, and there may be others, so read the whole thing instead of checking only those three. The direct link is https://platform.claude.com/docs/en/models/opus-5-6/migration-guide#request-requirements. Much of the guide is about moving code over from an earlier model, but freshly written code can include one of these settings too, so go through the requirements before you build your request logic.